To decide when his loop has fetched all tunnels, Kwame keeps requesting more until he receives an empty batch. He would like a cleaner stopping rule for his nightly sync script.

The response of the Claude API's List Tunnels endpoint (`GET /v1/tunnels`) provides one. It has two fields. `data` is an array of `BetaTunnel` objects, the tunnels on the current page. `next_page` is either a string, the cursor for the next page, or null when there are no more results.

His loop becomes simple: process everything in `data`, then look at `next_page`. If it is a string, he sends it as the `page` query parameter of the next request. If it is null, he is finished, with no extra call needed.

Each request must carry `anthropic-beta: mcp-tunnels-2026-06-22`, because the Tunnels API is in research preview; it may change without a deprecation period.